A Java expense-report assistant fails whenever the API says a request can't be used with the conversation it is holding server-side. The developer would prefer that the chat simply go on the ordinary way.

The SDK thread helper for message threads (beta, Claude API) does not absorb every error. Both `thread_fingerprint_mismatch` and `thread_unsupported_request` reach application code. To carry on without the `thread` parameter after `thread_unsupported_request`, he sets an option when creating the helper: in Java, `unsupportedRequestBehavior` set to `CONTINUE_UNTHREADED`.

| SDK | Option | Value |
| --- | --- | --- |
| Python | `unsupported_request_behavior` | `continue_unthreaded` |
| Ruby | `unsupported_request_behavior` | `:continue_unthreaded` |
| TypeScript, PHP | `unsupportedRequestBehavior` | `continue_unthreaded` |
| Java | `unsupportedRequestBehavior` | `CONTINUE_UNTHREADED` |
| C# | `UnsupportedRequestBehavior` | `ContinueUnthreaded` |
| Go | `UnsupportedRequestBehavior` | `BetaMessageThreadUnsupportedRequestBehaviorContinueUnthreaded` |

He still handles `thread_fingerprint_mismatch` in his own code.